**Does the resumption token show up early in the stream, so I can stash it in case Wi-Fi cuts out mid-answer?**

It doesn't. With Resumable Messages (beta on the Claude API), the token arrives only at the end of a response. If the connection drops while the first request of a turn is still in flight, you never receive a token, and that request can't be resumed. Use the error recovery steps for streaming messages in that situation.

A resuming request is in a different position, because it was sent with a token that you already hold. If its response never arrives, send it again with that same token, keeping in mind that each retry the API serves is billed.